**Q: We set `allowedWorkspaceFolders` on our third-party Claude Desktop deployment. Does it also apply to the file pane and the git panel in the Code tab?**

Yes, from v1.37937.0 onward. That Claude Desktop release, dated 2026-08-25, changed both the file pane and the git panel of the Code tab on third-party (3P) deployments so that they follow the administrator's `allowedWorkspaceFolders` setting. Because the behavior came with v1.37937.0, confirm that your users' computers run that version or a later one before you count on those two parts of the Code tab respecting the setting.